Judgment, the recommendation and the advice itself stay with the financial advisor, while gathering, organizing, summarizing, comparing and presenting information are Claude's part. That split of roles is the one set out for Claude for Financial Advisors, a plugin of ready-to-run workflows in Claude Cowork. Only financial professionals are meant to use it, and it does not constitute investment advice, legal advice or tax advice.